**How to Staff an AI Pilot and Bring Users Along**

These steps follow the advice in Anthropic's Enterprise AI Transformation Guide and apply once an organization has agreed on its pilot project.

1. **Commit real time.** Give the team clear roles and dedicated time commitments. The guide warns against treating AI as one more responsibility for people who are already stretched.

2. **Fill four roles.**
   - The *pilot lead* owns outcomes and coordinates across functions.
   - *Technical resources* handle implementation and troubleshooting.
   - *Business users* supply domain expertise and test real-world scenarios.
   - *Executive sponsors* remove organizational barriers and keep stakeholders aligned.

3. **Prepare for resistance.** According to the guide, user resistance and adoption gaps emerge when team members feel threatened by AI or find the new workflows disruptive. Involve them early in pilot design, and run hands-on training that builds confidence rather than only explaining features.

4. **Recognize the people who adopt first.** Celebrate early adopters, who become internal advocates. If someone discovers a better way to use the technology, amplify that insight across the organization.

5. **Give the team a regular audience.** Create structured opportunities for cross-functional learning. The guide's example is a monthly "AI Showcase," a session at which pilot teams highlight their projects. Each session should include live demonstrations of AI capabilities, before-and-after comparisons of work processes, and open discussion of the challenges teams encountered and the solutions they found.